Two engineers disagree over lunch. Luis says their gateway opens the traffic between Claude Code sessions and Anthropic. Greta remembers a machine where the gateway seemed to pass it along unopened. Both can be right about the self-hosted Agent Proxy.

A session's API calls to Anthropic include model calls, claude.ai connector calls, and the session's transcript. The proxy decrypts them. On some API routes, model calls included, it also redeems the session's token for its Anthropic token, which is a token that the Anthropic API accepts directly. That is the behavior Luis describes.

Greta's case involves a session whose tokens also work without the proxy, such as one on a runner that registers directly. A runner is the pod, VM, or container that takes a session. For such a session, the proxy can pass the connection through without decrypting it.